**Where a Claude Desktop session runs decides which managed settings arrive**

A session's location determines which managed settings it receives in Claude Desktop. A session on the local machine, one in the cloud, one over SSH and a Cowork session can each draw on different sources. Enforcement of model limits doesn't differ between the desktop app and the command line, though: Claude Code sessions in Desktop treat model restrictions exactly as the terminal CLI treats them, and `availableModels` is one such restriction.